A person starting a proposal or spec knows things about the project that Claude does not. Closing that gap in knowledge, so that Claude can give smart guidance later in the writing process, is the stated purpose of the first stage in a workflow Anthropic wrote for co-authoring documents. The stage is called Context Gathering, and the workflow belongs to the doc-coauthoring skill, found at `skills/doc-coauthoring/SKILL.md` in the anthropics/skills repository.